Jonas, a translator in Hamburg, is revising a brochure in Claude Docs, where two reviewers left notes on the same sentence. He wants to read them without leaving the keyboard.

The comment shortcut does this. With the cursor in the commented text and nothing selected, Cmd+Option+M (Ctrl+Alt+M on Windows) moves focus to the comment. Escape puts the cursor back where it was, and pressing the shortcut again from the text opens the next comment on the same words.

Jonas uses a German layout on Windows, where an exception may apply. On some Windows keyboard layouts, such as German, Russian and Greek, Ctrl+Alt+M still adds a comment to selected text but doesn't open the comment at the cursor. In that case he reaches it from the comments beside the text: he presses Escape to leave the text, and then Tab until he gets to them.